Exporting Claude data gives a user a copy of their chats, and it can be done at any time. This covers chats made with Claude Sonnet 4.6, the model removed from the Claude model selector on the Free, Pro, Max, and Ultra plans as of December 8, 2026. Those chats were not deleted by the removal and remain in the account, so the export produces an additional copy.